**Updating our cost calculator from the 5.1 models to the 5.2 models. Which constants change?**

Change the input and output rates, and keep the cache read multiplier. Claude Fable 5.1 and Claude Mythos 5.1 cost $10 USD per million input tokens and $50 USD per million output tokens. Claude Fable 5.2 and Claude Mythos 5.2 are cheaper, at $8 and $40. Cache reads, meaning hits and refreshes, cost 0.025 times the base input price on all four of these models. Applied to the $8 base, that gives $0.20 per million tokens on the 5.2 models. Store the multiplier per model, because cache read pricing differs across other Claude models.